**Budget brief: moving a nightly coding agent from Claude Opus 5 to Claude Opus 5.5**

To: engineering finance
From: platform team

**Recommendation.** Approve a trial of Claude Opus 5.5 (`claude-opus-5-5`) for the agent that works through our maintenance backlog overnight.

**Why this model.** Anthropic released it on September 22, 2026 for long-running agentic coding and knowledge work, which describes our job. It launched with a 1M token context window, a maximum output of 128k tokens, and adaptive thinking that is always on.

**Price.** MTok means one million tokens. The launch price was $4 / $20 USD per MTok (input / output), against $5 / $25 USD for Claude Opus 5. Our month is about 300 MTok of input and 40 MTok of output:

| Model | Input | Output | Total |
|---|---|---|---|
| Claude Opus 5 | 300 × $5 = $1,500 | 40 × $25 = $1,000 | $2,500 |
| Claude Opus 5.5 | 300 × $4 = $1,200 | 40 × $20 = $800 | $2,000 |

The estimate assumes equal token counts on both models, which the trial has to confirm. It also ignores prompt caching, where the price of a cache read differs by model.

**Where we can run it.** At launch the model was offered on five platforms: the Claude API, Claude in Amazon Bedrock, Claude Platform on AWS, Claude Models on Google Cloud (Google managed), and Claude in Microsoft Foundry.

**Left out of the estimate.** Fast mode became available for Claude Opus 5.5 on the same date, on the Claude API and as a research preview. A nightly job isn't waiting on a person, so we will evaluate fast mode separately.